**Q: To change an existing federation issuer in the Claude API, I assume I send a PUT or PATCH to its URL. Is that correct?**

That assumption is mistaken: the update method is **POST**. Update Federation Issuer shares its path with Get Federation Issuer, and only the method differs:

```
GET  /v1/organizations/federation_issuers/{federation_issuer_id}
POST /v1/organizations/federation_issuers/{federation_issuer_id}
```

Replace `{federation_issuer_id}` with the ID of the issuer you want. **GET** retrieves that single issuer, while **POST** updates it.

Reading and updating have identical authentication requirements. You need an OAuth access token with the `org:admin` scope, obtained through `ant auth login --scope org:admin` or a workload identity federation rule. An Admin API key is not accepted on either of these beta organization endpoints.